An IT administrator at a school network wants Claude answering in two staff channels only. A colleague told him to turn off **Respond in all channels**, but his **Slack** page under **Claude's access > Channels** shows a switch called **Respond in channels**.

The different label means his organization has a single on-or-off switch for Claude Tag in place of the per-scope switches, which control channels and workspaces individually. Limiting Claude to chosen channels needs those per-scope switches, so he can't do it that way. Turning his switch off stops Claude in every channel of every connected workspace.

His alternative is to name the channels Claude must avoid. **Blocked channel patterns**, on the **Advanced** tab of the **Slack** page and each workspace's page, keep Claude from reading or responding in channels with matching names, even when invited, except in some Enterprise Grid setups.